# Managing Claude Code across a team: four changes from June 2026

Administrators who manage Claude Code for many developers gained several controls in the releases of June 2 to June 4, 2026.

**Bounding the version.** Claude Code 2.1.163 (June 4, 2026) introduced two managed settings, `requiredMinimumVersion` and `requiredMaximumVersion`. Together they described an allowed range of versions. When the installed version fell outside that range, Claude Code refused to start and directed the user to an approved version. A developer can check the installed version with this command:

```
claude --version
```

**Seeing which plugins are installed.** The same 2.1.163 release added the `/plugin list` command, which showed the installed plugins. Two filters narrowed the output:

```
/plugin list --enabled
/plugin list --disabled
```

**Splitting usage by team.** From Claude Code 2.1.161 (June 2, 2026), the values in the `OTEL_RESOURCE_ATTRIBUTES` environment variable were attached as labels to metric datapoints. An organization that wanted usage metrics broken down by a custom dimension, such as team or repo, could slice on those labels.

**Retiring a dead variable.** Claude Code 2.1.160 (June 2, 2026) removed `CLAUDE_CODE_OPUS_4_6_FAST_MODE_OVERRIDE`. The environment variable became a no-op, so setting it had no effect from that release. An administrator who finds it in a shared environment configuration can delete it once every machine runs 2.1.160 or later.